A release manager has tightened the rules for which version strings may be pinned in claude-agent-sdk-python, and she wants one convenient place to try both good and bad inputs.

According to the repository's `verify` skill, that place is `update_cli_version.py <version>`, because the whole validator surface is reachable through it. A concrete version writes the file. These inputs each exit 1, each with its own distinct message, and leave the file untouched:

- `latest` and `stable`
- `v2.1.207`
- `next`
- `2.1`
- a quote-breakout string

Working in the skill's temporary sandbox, she runs the script once per input. For the concrete version she checks that the file was written. For every rejected input she checks three things: the exit status is 1, the message differs from the other rejections, and the file has not changed.